**Hiding an upload or download tool from users until it is tested**

Deploying a new tool to a Claude connector shows it to every user of that connector by default. A developer who wants to try an upload or download tool first (file transfers use the experimental `io.modelcontextprotocol/files` extension) makes two changes on the MCP server. The server lists the tool only when a test account requests `tools/list`. It also marks every `tools/list` response, including those for other accounts, with `cacheScope` set to `"private"`.